**Swap first, or append the user's message and send first?**

*Python, Claude API. My background summary is done. I planned to finish this turn, then swap afterward.*

Reverse that order. With background compaction (beta, header `compact-2026-09-04`), the swapped history goes out on the first request after the summary block arrives, so that thinking produced while the summary was being written stays valid. Check at the top of each turn:

```python
if pending is not None and pending.done():
    swap_in(history, pending.result(), sent)
    pending = None

history.append({"role": "user", "content": question})
```

`pending` is the compaction future. `swap_in` replaces the first `sent` messages with the summary when `stop_reason` is `"compaction"`. The turn's request follows. If you send thinking blocks back on a model with preserved thinking, the conditions for kept thinking must also hold for those turns.